**Q: We use Claude Tag, and some of our channels include guests or are Slack Connect channels. Is there a way to have an access bundle apply in those as well?**

There is. The Claude Code 2.1.275 changelog lists attach conditions for access bundles, added in Claude Tag settings. With attach conditions, a bundle can also apply in channels with guests or in Slack Connect channels, and not just in member-only channels.

The role matters: the changelog says an Owner can let a bundle apply in those channels. For your setup, an Owner would set the attach condition on the bundle in Claude Tag settings.